`tasks/result` retrieves the result of a task under Model Context Protocol (MCP) proposal SEP-1686 (Tasks, created 2025-10-20), where a task wraps a request for deferred retrieval. Receivers, the parties executing tasks, MUST return results only when the status is `completed` and MUST return an error for any other status. Requestors MAY call it multiple times for the same task while the task remains available.

```json
{"jsonrpc":"2.0","id":4,"method":"tasks/result","params":{"taskId":"<id>","_meta":{"modelcontextprotocol.io/related-task":{"taskId":"<id>"}}}}
```

SEP-1686 is a historical record of the experimental tasks feature in the `2025-11-25` specification.